Work with an AI agent can span more than one session and more than one device. Letting that work continue cleanly across both is the stated role of a group of session tools that includes hello, handoff and wrap-up. The tools are part of Vertiso Memory, a Claude marketplace plugin, and this account of their role comes from the plugin's own listing.